**Q: I work on a security team at a U.S. state agency. Is there any way for us to use Claude Mythos to look for vulnerabilities, and where does it run?**

An Anthropic article dated November 30, 2026 announced that verified U.S. public sector security teams could use Claude Mythos 5.2 for cyber defense, along with Claude Opus 5.5 and Claude Sonnet 5.5. The models were made available for this purpose in AWS GovCloud (US). According to the article's headline, these cyber defenders could now find and fix hidden vulnerabilities with Claude Mythos in that environment. The condition to note is the word "verified": the announcement applied to U.S. public sector security teams that had been verified, so your team would need that status to be covered by it.